An engineering lead wants his agent to work with the team's Linear issues and also to call a weather function that runs in his own application.

Claude Managed Agents covers these with two kinds of tool, as the launch-your-agent reference shows. An MCP server, here Linear's, is declared in `mcp_servers` by URL, and an `mcp_toolset` entry in `tools` exposes its tools by naming that server:

```jsonc
"mcp_servers": [{"type": "url", "name": "linear", "url": "https://mcp.linear.app/mcp"}]
"tools": [
  {"type": "mcp_toolset", "mcp_server_name": "linear"},
  {"type": "custom", "name": "get_weather", "description": "...",
   "input_schema": {"type": "object", "properties": {...}, "required": [...]}}
]
```

MCP tools default to `always_ask`. Adding `"default_config": {"permission_policy": {"type": "always_allow"}}` to the toolset changes that. The weather function is a `custom` tool with a `name`, `description` and `input_schema`, and it is client-executed, so his code runs it.